Five numbers give the overview of a TRES Finance gap review: the net fiat gap, how many gaps are positive (ledger above on-chain), how many are negative (ledger below on-chain), how many asset groups there are, and how many transactions are pending. Each has its own summary card on a dark, finance-styled page whose sticky header displays the target date and a badge with the refresh timestamp. This layout is required of the HTML dashboard that the `tres-recon-gaps` skill of the TRES Finance plugin for Claude Code has Claude generate.